**Required for everyone, except the people who tested it first**

After a rollout in a Claude Enterprise organization, a plugin is `required` organization-wide, yet the early testers are still on `available`. The organization-wide change did take effect. The testers are unaffected because their group has its own value left over from the pilot, and in the Plugins API that value replaces the organization's for them instead of adding to it. The leftover is a group installation setting, removed with `DELETE /v1/organizations/plugins/{plugin_id}/installation_settings/{target}` using the group's ID.